While tidying a repository on her Ubuntu workstation, a backend developer finds an empty file at `.claude/settings.local.json` that she didn't create and that is marked read-only.

Claude Code can identify it. Both `claude doctor` and `/status` show a warning that lists such files. In `claude doctor` it begins:

```text
- Sandbox mask files left behind at write-deny paths: /home/you/project/.claude/settings.local.json
```

A mask file is a 0-byte read-only placeholder at a path that the Claude Code sandbox denies writes to. The warning appears on Linux and WSL2 when sandboxing is enabled with filesystem isolation on, which matches her setup.

She shouldn't delete the file right away, because a placeholder that a sandbox is still using is a live part of its write protection. She first quits every Claude Code session that can write there and waits for their commands to finish, then removes it with `rm`.